Claude Platform offers two routes for adding a Google Cloud KMS key as a customer-managed encryption key (CMEK) and attaching it to a workspace. You can work by hand in the Claude Console, or use the Admin API when you want to script the job. Claude Models on Google Cloud (Anthropic managed) follows the Claude Platform steps for adding and attaching the key. Attaching a key to a workspace can't be undone.